Suppose a user of a Claude Managed Agents session writes "Summarize the README", adds "Actually also check the CONTRIBUTING guide", and finishes with "And compare the two". The client connects to the session's event stream first and sends all three with no pause for replies. On that stream the agent's response arrives as a coherent turn covering the three requests. Server-side message queuing, which processes user events in order, makes this work.